The `event` field of a hookify rule states which hook event triggers the rule, and it is required. In Anthropic's hookify plugin the field accepts five values. `bash` covers Bash tool commands, and `file` covers the Edit, Write and MultiEdit tools. `stop` applies when the agent wants to stop, `prompt` applies when the user submits a prompt, and `all` applies to all events.

```yaml
event: file
```